**Avoiding duplicate or malformed `mnt` entries on a macOS Managed Agents host**

Every run of this command appends a new line, so execute it just once when preparing macOS for memory stores on a self-hosted Claude Managed Agents worker (Claude API beta):

```bash
printf 'mnt\tSystem/Volumes/Data/mnt\n' | sudo tee -a /etc/synthetic.conf
```

The `\t` writes the tab required between the columns. Inspect the file beforehand with tabs shown as `^I` and line ends as `$`. An existing `mnt^ISystem/Volumes/Data/mnt$` means skip the append. A different `mnt` line means halt, as `/mnt` is already defined. An unterminated final line needs `echo | sudo tee -a /etc/synthetic.conf` first. The inspection command is `cat -et /etc/synthetic.conf`.